**`prefix_mismatch_behavior: "error"` as a diagnostic tool**

Setting `thinking.block_binding.prefix_mismatch_behavior` to `"error"` makes the Claude API return a 400 error when a thinking block fails the prefix check, the test that earlier content is unchanged. The setting needs the beta header `thinking-binding-controls-2026-08-01` and concerns models with preserved thinking, such as `claude-opus-5-6`. It helps when a response shows a `prefix_binding_mismatch` entry and you have no request logs. Send the request again with this setting and read the sentence that says what differs, if the error includes one.

```json
{
  "thinking": {
    "type": "adaptive",
    "block_binding": {
      "prefix_mismatch_behavior": "error"
    }
  }
}
```